Pose persistence, physics-lite interface metrics, protease exposure, stability proxies and immunogenicity are the checks that wait until the end when validation time for designed binders is tight. Their labels are A10, A11, B5, B6 and B9. Only the write-up follows, and time must always remain for dossier topic (9), "not checked and why". This ranking closes the time-short order of work given by the binder-gauntlet skill in the anthropics/life-sciences repository.